Kenji's nightly job sends Claude a single question and logs the reply. It relied on `unstable_v2_prompt()`, which TypeScript Agent SDK 0.3.142 removed, and he needs a replacement that does the same one-shot work.

The `query()` API, also called V1, covers it. The question goes in `prompt` and the model goes inside `options`. Where the old function gave back one awaited result, `query()` is iterated with `for await`, and the code picks out the message whose `type` is `"result"` and whose `subtype` is `"success"`:

```typescript
import { query } from "@anthropic-ai/claude-agent-sdk";

const q = query({
  prompt: "What is 2 + 2?",
  options: { model: "claude-opus-4-7" }
});

for await (const msg of q) {
  if (msg.type === "result" && msg.subtype === "success") {
    console.log(msg.result);
  }
}
```

The answer that Kenji logs is in `msg.result`.